One thousand Max plan users made up the first test group when Anthropic began letting Claude act directly inside a web browser. Interested users joined a waitlist, and Anthropic planned to widen access step by step while it strengthened its safety measures. The product they tested, announced on August 25, 2025, was Claude in Chrome, an extension that trusted users could direct to carry out actions for them within Chrome.